# Version guide: conversation-history errors that `claude update` resolves

When a Claude Code session keeps failing with the same HTTP 400 error, the installed version may be the cause. Four releases changed how Claude Code handles history that the API refuses. Compare the error with the list below.

**Older than v2.1.156, using Opus 4.7 or Opus 4.8.** Mismatch errors such as `orphaned tool_result in conversation history` can arise during normal tool use, and `/rewind` won't clear them. Run `claude update` before anything else. The regular recovery is then `/rewind`, or Esc pressed twice, to go back to a checkpoint ahead of the corrupted turn.

**Older than v2.1.246.** A saved session with unsupported tool content had that tool use and its result sent back to the API. Every resumed turn failed with an error like `messages.1.content.0.server_tool_use.name: Input should be 'web_search', 'web_fetch', ...`. Update, then resume the session again.

**Older than v2.1.280.** The wording `role 'system' must precede an 'assistant' message or end the array` went unrecognized, so the error surfaced even for system messages that Claude Code had sent itself, and all later turns failed. On newer versions, its appearance means Claude Code can't remove the refused message, which usually points to a proxy or LLM gateway that added one.

**v2.1.281 or earlier.** Two kinds of refused blocks stayed in the request:

- With ``Invalid `data` in `redacted_thinking` block``, every later turn failed. Update and resume, and use `/clear` if the error remains.
- With the web search decryption errors (`encrypted_content`, `encrypted_index`, `Failed to decrypt web search result content`), later turns and `/compact` failed. Update and resume. From v2.1.282, Claude Code omits the search calls, results and citations and retries once without showing the error.